Weekly active users at a project-tracking tool have barely moved for a quarter. The customer success manager finds this odd, since large clients seem busier than ever while small teams have gone quiet.

Both impressions could be right. According to the metrics-review skill in Anthropic's product-management plugin, hosted in the GitHub repository anthropics/knowledge-work-plugins, segment analysis often reveals that an aggregate metric masks important differences. An aggregate is the overall figure, and segments are groups of users within it. The skill observes that a flat overall number might hide one segment growing and another shrinking. The manager should therefore look at the figure split by group, here large clients against small teams. The skill's workflow supports this: when a product analytics tool is connected, it has Claude pull segment breakdowns if available, and it asks whether an aggregate trend is driven by a specific cohort.